Thousands of unrelated supplier spec sheets sit in a procurement tool's queue, more than one context window can hold, and running a frontier Claude model over all of them is expensive. The orchestrator pattern fits this shape: a frontier model plans and delegates bulk work to cheaper workers. It buys something only when there is bulk to hand off, meaning many independent pieces, ideally too many for one context window.

Anthropic's measurements show the trade. On work larger than any context window, orchestration cost about half as much as the frontier model solo, for a lower score. On routine search work it paid as tail insurance, at about half the average cost and less still at the expensive tail, but the result reversed on the harder full set.

As an architecture change, it needs validating on real spec sheets for both cost and score.